**No end-of-run event after a session delete**

An application that listens for the end of workflow runs in Claude Managed Agents gets no such notice when a session is successfully deleted with runs still open: the `workflow_run` event for their end is never sent. The delete can also be refused with a 400 error, and an `idle` status does not rule that out. To avoid both outcomes in this beta feature, delete only an `idle` session whose runs have all ended, either on their own or after a `user.message` that asks the agent to stop them.